**Q: Closing an async stream before any response comes back: does my handler's `onComplete` fire? Anthropic Java SDK.**

It does from version 3.19.0 (2026-12-09) of the Anthropic Java SDK. That release began calling a handler's `onComplete` also when the `AsyncStreamResponse` is closed before its response arrives. A call to `onComplete` can therefore come from an early close, so code in that callback should not assume that a response was received.

Version 3.19.0 made a related change to `onCompleteFuture()`. Canceling the future that it returns closes the `AsyncStreamResponse` or `AutoPagerAsync`. In earlier versions, the stream or pager ran on to its end after that cancellation.